**`validate_tool_output`: cases that are skipped**

`validate_tool_output` is the method in `mcp-client-rust`, the Rust tutorial client for the Model Context Protocol (MCP), that checks a `CallToolResult` against the tool's declared `outputSchema`. It returns `Ok(())` early in two cases. One is a tool with no compiled validator in `output_schemas`, the map from tool names to `jsonschema` validators. The other is a result with `is_error` set, since an error result carries a message rather than data.

```rust
let Some(validator) = self.output_schemas.get(name) else {
    return Ok(());
};
if result.is_error.unwrap_or(false) {
    return Ok(());
}
```